A front-end developer has watched a banner, a discount and a page layout get personalized by separate tools and end up contradicting each other. She wants to know what could change all three in step. Netomi's stream-based agentic runtime adapts them together. CEO Puneet Mehta described it as the first of three new technologies that work together in the architecture Netomi rethought for its Agentic Digital Experience (ADX). The runtime keeps interpreting the scene, which includes what the customer is doing, which elements are on screen, and how they relate to one another. According to Mehta, that ongoing reading is what lets it adapt content, offers and layout together as circumstances change. The other two technologies are Netomi's digital world model and primed reasoning.